The list call of the Claude Models API, `client.models.list()` in the Anthropic SDKs, returns all models together with their `capabilities` data, so its results can be filtered at runtime to select a model by feature. This Python snippet, with `client` as an SDK client instance, keeps the models that support vision, which the API names `image_input`. The first condition skips any model whose `capabilities` is `None`.

```python
vision_models = [
    m for m in client.models.list()
    if m.capabilities and m.capabilities.image_input.supported
]
```